**Fixing authentication failures on the Analytics API**

Two 401 responses can come from the beta Claude for Government Analytics API. One follows from a bad key, including a key revoked because its organization was deactivated. The message is `invalid or revoked admin API key`, and the fix is to check the key or create a new one. The other can occur with a client or SDK that sends only `Authorization: Bearer`, which the API doesn't read. That message is `x-api-key header is required`, and the fix is to add the header manually:

```http
x-api-key: <your-admin-api-key>
```